**`--add-dir` and read-only git commands in other repositories**

The `--add-dir` flag of Claude Code names a repository so that read-only git commands run there without prompts. This became relevant with Claude Code 2.1.325 (November 13, 2026), which made such commands ask first in any repository that is neither the project's own nor one you trusted. Listing the repository in the `additionalDirectories` setting does not have this effect; only `--add-dir` does.